**Q: We read `tool.accept_decision` in Claude for M365 traces as "what the user clicked on the approval card." Correct?**

No. The add-in sets `tool.accept_decision` on the `agent.tool_execution` span when the tool starts, and the value records whether the user's approval was required at that moment. It is `manual`, `auto_accept`, or `deferred`. It does not record whether an approval card was shown, before or during the run, or what the user answered.

The attribute is not set when `tool.caller` is `server_tool`, meaning the model provider runs the tool, or on a PowerPoint slide worker's call.

The span goes to a custom OpenTelemetry collector, available to Claude Enterprise organizations and to direct-provider deployments on Amazon Bedrock, Google Cloud Vertex AI, Microsoft Foundry, or an LLM gateway.